**Turning a brainstorm into the organization's format**

When a brainstorm with Claude has made an idea concrete, the next step in Anthropic's AI-native SDLC playbook is to get it written down in the format the organization uses. The originator requests that write-up from Claude. To make the format available for repeated use, a technical team member can build it as a skill, and a lead gives the sign-off. The format that Claude follows is the organization's template for `intent.md`, the proto-spec that starts development.